**Questions and answers for contributors to anthropic-sdk-typescript**

The answers follow REVIEW.md, the review instructions of the anthropics/anthropic-sdk-typescript repository, which list what reviewers report as Important.

*How are initialisms cased in a new hand-written public name, parameter or option?*
In PascalCase and camelCase they are in capitals, as in `APIKey` and `baseURL`, unless one starts a camelCase name, as in `apiKey`. An option or property uses `Id`, as in `userId`. Product names that aren't initialisms keep their capitals, as `GitLab` does. Names that override or implement an existing one, or that are the same option on another client, are excepted.

*How long can a comment be?*
On a symbol that is not public, a comment past three lines is reported. A comment that restates the code is also reported.

*Can `constructor.name` identify an SDK class in a log?*
No. It is flagged in a header, log or error, since bundlers rename classes.

*Is a non-null `!` acceptable on `Map.get()`?*
It is reported in `src/` and `packages/*/src/`, where the code should handle the missing key.

*Can a new SDK-defined toolset failure be a plain `ToolError`?*
It cannot be thrown as a plain `ToolError` or `ToolsetUsageError` without being reported, and a helper function is no substitute for a class. Every such failure has a subclass in `src/lib/internal/toolsets/errors.ts`.

*Where does an option go if only one toolset family reads it?*
It belongs in the family's own class or options type. Such an option, or a branch on one family, is flagged in `src/lib/internal/toolsets/core.ts`.